**Linked billing's one-to-one rule**

Linked billing (beta on the Claude API) pairs customer organizations with user profiles strictly one-to-one inside each OAuth app. A user profile is the developer's record for a customer. The limit runs in both directions: a customer's Claude organization can be linked to just one of the developer's profiles, and a profile can be linked to just one organization. Work out which profile represents which organization before linking the first customer.